`web_search` and `web_fetch` each carry their own domain list in Claude Managed Agents, and nothing requires the two lists to be of the same kind. In the toolset below, search is confined to two hosts by `allowed_domains`, while fetch uses `blocked_domains` to stay away from one host. The rule against combining `allowed_domains` and `blocked_domains` concerns a single entry, so this pairing across two entries is valid.

```json
{
  "type": "agent_toolset_20260401",
  "configs": [
    { "type": "web_search", "name": "web_search", "enabled": true, "allowed_domains": ["docs.example.com", "arxiv.org"] },
    { "type": "web_fetch", "name": "web_fetch", "enabled": true, "blocked_domains": ["ads.example.com"] }
  ]
}
```